# Four mistaken beliefs about the advisor tool

The advisor tool is a beta feature of the Claude Messages API that pairs an executor model with a higher-intelligence advisor model, called server-side during generation. Each belief below leads to incorrect client code.

**"Catching HTTP 429 covers all rate limiting."** It covers the executor, whose rate limit fails the entire request with a 429. When the advisor is throttled, the tool result carries the error code `too_many_requests`. Advisor calls also consume the same per-model bucket as direct calls to the advisor model.

**"A `tool_use` stop means the advisor has already answered."** The executor may have called the advisor and one of your client tools in the same turn. The response then ends with `stop_reason: "tool_use"` while the advisor call is still waiting. Return your `tool_result` blocks in the normal way, with the advisor tool still defined, and the waiting call runs as that request begins.

**"A history with advisor results obliges me to keep the tool forever."** A follow-up request may drop the tool from `tools`. The API retains the historical `advisor_tool_result` blocks, and the model has no advisor to call in that request. Two conditions hold: no advisor call is pending, and the `advisor-tool-2026-03-01` header is still sent. That header covers advisor result blocks and not thinking blocks, so a history with thinking blocks can still produce a 400 error.

**"Every `pause_turn` is resumed by resending the messages."** With Resumable Messages (beta) enabled on the request, the continuation uses the resumption token from the paused response. Enabling the feature on a continuation request and omitting the token can return a 400 error.